The runbook for a legal-template generator's new agent backend has two blanks: how to make Google Kubernetes Engine (GKE) support isolated pods for agent tools, and which installer versions are safe. The cluster runs GKE 1.36.3-gke.1767000.

Self-hosted Claude Managed Agents relies on GKE's Agent Sandbox add-on, so the first blank gets this command:

```bash
gcloud beta container clusters update <cluster> --enable-agent-sandbox
```

The runbook also needs a branch for a cluster where the add-on was enabled earlier. That cluster must be checked for a needed migration, and having zero sandboxes doesn't excuse the check.

The second blank concerns Helm, which installs the charts. On GKE 1.36.3-gke.1767000 or later, stay away from Helm 4.0.0 through 4.1.0. The trouble is delayed: the sandbox chart installs with those versions, but it can refuse a `helm upgrade` later on.